**What goes into Claude's `messages/count_tokens` endpoint, and what comes back?**

The input is the same structured list you would use to create a message with the Claude Messages API. System prompts, tools, images and PDFs are all supported. The output is the total number of input tokens:

```json
{ "input_tokens": 14 }
```

Media has a condition: images and PDFs have to be base64-encoded, since `image` or `document` blocks with a `url` or `file` source get an `invalid_request_error`. Tools have one as well: client tools and the advisor tool can be counted, while other server tools and the MCP connector produce the same error.